**Q: I thought the export was a full clone of my Claude Desktop setup. Why are my connectors and "Always allow" choices gone on the new machine?**

The export isn't a full clone. A Claude Desktop export zip file for Claude for Government leaves out data such as:

* **Access:** sign-ins and their tokens, connectors, and tool permissions such as **Always allow**
* **Project details:** a project's description, its links, and hidden files such as `.env`
* **Other folders:** folders you added to a project or task, apart from their paths

So your connectors and permissions were never in the file. The move is a copy, and your data stays on the old computer, so keep that computer until you finish the move.